**Plan: add a user-messaging tool only once a job goes async, and skip prompt changes. Reasonable?**

Both parts need to change. With async tools on the Messages API, where slow calls get a `status: "running"` result first and the outcome later, a tool that sends the user a message goes in `tools` on the first request. The wait tool, which Claude calls when it has nothing to do until a result arrives, is declared on the first request too.

The system prompt also has to say when to use the messaging tool. Cover two cases: use it for reports written before calling `wait`, and reply in ordinary text when no call is running. For a tool named `send_to_user`, that could read:

```text
Use send_to_user for any report you write before calling wait.
When no call is running, reply in ordinary text.
```